Preparing next quarter's forecast, a finance business partner at a software company needs to talk through how much the legal department has spent, how that compares with what was set aside, and what the outside lawyers charge. Those figures live in Brightflag. For money questions like these, the Brightflag plugin for Claude provides five spend, budget and rate tools:

```
get_spend_overview
get_spend_configuration
get_matter_spend_and_budget
search_cost_center_budgets
search_timekeeper_rates
```

Three begin with `get_` and two with `search_`. Their names refer to a spend overview, the spend configuration, spend and budget for a matter, cost center budgets, and timekeeper rates. They belong to a plugin in the Claude marketplace whose stated purpose is letting users interact with matter, vendor and spend data within Claude once they connect to Brightflag.